**Contextualizing several chunks at once with safe token totals**

Sending Claude context requests for multiple chunks simultaneously means several threads add to the same token totals. The Claude Cookbook contextual retrieval guide of September 13, 2024 protects its four counters (`input`, `output`, `cache_read`, `cache_creation`) with a `threading.Lock`. Work is submitted to a Python `ThreadPoolExecutor`, and results are collected through `as_completed`. The number of workers defaults to 1 and is set by the `parallel_threads` argument of `ContextualVectorDB.load_data`.

```python
with ThreadPoolExecutor(max_workers=parallel_threads) as executor:
    futures = []
    for doc in dataset:
        for chunk in doc["chunks"]:
            futures.append(executor.submit(process_chunk, doc, chunk))
    for future in tqdm(as_completed(futures), total=total_chunks, desc="Processing chunks"):
        result = future.result()
```